Ingrid is adding a chat bridge to her Claude Code plugin and wants to know exactly what she can write for it, including how to give the setup dialog a friendlier title than her server's internal name.

A bridge like this is declared in the manifest's `channels` array. Each entry is a strict object bound to one of the plugin's MCP servers, and it has three fields:

- `server` is required. It is the key of the server in this plugin's `mcpServers`.
- `displayName` is optional. It appears in the configuration dialog title and defaults to the server name.
- `userConfig` is optional. It lists options to prompt for, in the same shape as the top-level `userConfig`, and saved values substitute into `${user_config.KEY}` references in the server's `env`.

Ingrid sets `"server": "telegram"` and `"displayName": "Telegram"`, so the dialog shows the capitalized name.